A courier company's developer wants to try the parcel-tracking integration from his laptop, so he considers publishing a container port "just for an afternoon." In a Claude Enterprise MCP tunnel on Docker Compose, the Compose file must stay free of `ports` entries.

The reason lies in `mcp-proxy`, the stack's proxy that sits in front of the company's MCP servers. It doesn't authenticate its caller. Any process able to reach the proxy can therefore reach those servers too.

Three rules keep other processes away from it:

* `docker-compose.yaml` gets no `ports` entries.
* Other containers, test tools included, stay off the Docker network that Compose creates.
* Only a limited set of people can run processes on the host.

He drops the port idea and also reviews who can run processes on the Linux VM.